A valid API key is not enough for every Claude API call made by code in a `limited` cloud sandbox. Claude Managed Agents, in beta with the header `managed-agents-2026-04-01`, is where these sandboxes run. Restricted calls sent from them come back with status 400 or 403 even though the key is good. File uploads and downloads can come back with 404, in a message that gives no cause; for those, check whether another organization owns the key. Restricted calls are fixed by moving them out of the sandbox.